The model ID `claude-sonnet-5` is the string a developer passes on the Claude API to call Claude Sonnet 5, a legacy Sonnet model. It carries no prefix. Four other platforms accept exactly the same string: Claude Platform on AWS, Microsoft Foundry, Claude Models on Google Cloud (Google managed), and Claude Models on Google Cloud (Anthropic managed). Amazon Bedrock is not in this group, because it uses prefixed IDs for the model.

```
claude-sonnet-5
```